A customer-managed encryption key affects access to local session transcripts, the records of sessions on users' machines, in Anthropic's Compliance API. While an organization's key cannot be used, requests for local session transcript content return 503 Service Unavailable. Session metadata is still listed during that time, so the sessions stay visible even though their transcript content cannot be read.